**Ranking actionable issues in MCP SDK repositories**

Only actionable issues receive a priority in a Model Context Protocol (MCP) SDK repository; an issue that is not actionable goes without one. For those that qualify, the SDK tier rules offer four levels, running from critical failures and high-severity security problems at the top to nice-to-haves and rare edge cases at the bottom. From most to least urgent, the required label names are `P0`, `P1`, `P2` and `P3`.